# How to create a bundle in Claude Tag

In Claude Tag, which brings Claude into Slack, a bundle is a named set of connectors, repositories, domain entries, plugins, and instructions. Claude takes on that set wherever the bundle applies. Bundles give a group of channels identical access, and they let you add a connector to only some channels from the start. You need the **Owner** role or the **Claude Tag Admin** permission, and the **Claude's access** area appears once the **Enable Claude Tag in Slack** switch is on.

1. **Create it.** Open **Organization settings > Claude Tag**, select the **Bundles** tab under **Claude's access**, and click **Add**. In the **Create a bundle** dialog, enter a **Name** and an optional **Description**, pick a **Color** and **Icon**, and click **Create**.
2. **Fill it.** On the bundle's page, click **Add** under **What's in it** and choose **Connector**, **Repository**, **Domain**, or **Plugin**. Each item saves as soon as you add it. A connector added this way applies only where the bundle does.
3. **Place it.** Under **Where it applies**, the **Slack** row's switch covers every workspace and channel, and a workspace row's switch covers that workspace. For a channel, click **Add place**, choose it under **Where**, and click **Add**. Finish with **Save changes**.

A new bundle applies nowhere until you turn on a row or add a place. You can also attach an existing bundle from the other direction: open the workspace or channel from the **Channels** tab, click **Add** under **Claude's access**, and select **Bundle**.

Choose a name that says what the bundle grants, such as `data-readonly` or `monitoring`, because you will read that name when deciding what a channel gets. A team name like `devprod-team` works when one team's full access is the unit you will reuse.